While Oskar was swapping in a renewed certificate on the company's sign-in server, a developer happened to be halfway through logging in. Her terminal stopped with `The gateway's TLS certificate changed during sign-in: it no longer matches the one you trusted`.

Claude Code's `/login` prints this when a sign-in request reaches a server whose certificate doesn't match the one that the developer accepted when `/login` started. On a Claude apps gateway, three things cause it: replicas behind one address serving different certificates, TLS interception on the path, or a certificate rotation while the sign-in is in progress, as happened here. Oskar makes sure that one certificate is served for the gateway hostname. The developer then starts the sign-in again and reviews the new certificate at the trust prompt.